Kwame, an infrastructure manager, plans to point the Claude add-in's traces at a small test server for a few weeks. He assumes that Anthropic keeps receiving its own copy of the spans in the meantime, so he isn't worried about the test server's disk being wiped.

That assumption doesn't hold for Office agents. When a custom OpenTelemetry endpoint is configured, telemetry goes exclusively to the organization's collector. Spans, the records that make up each turn's trace, aren't dual-sent to Anthropic. The rule applies to Claude Enterprise organizations and to direct-provider deployments on Amazon Bedrock, Google Vertex AI, or a gateway.

Before setting `otlp_endpoint`, Kwame should treat his collector as the sole destination for those spans and arrange storage accordingly. Metrics follow a separate route: the `office_agent.*` counters go to Anthropic only, and their increments reach his collector as span events.